A buy-side associate raises the sales forecast in a spreadsheet and finds that direct costs stay frozen, which inflates profit. A model built to the initiating-coverage skill's instructions ties the two together. The skill is part of the equity-research plugin in Anthropic's financial-services GitHub repository.

In Step 3 of Task 2 (Financial Modeling), under "Link to revenue," the skill has Claude do three things: calculate COGS (cost of goods sold, or cost of revenue) as a % of revenue, model gross margin by year, and link to the Assumptions tab. This follows the workflow's formula rule that all numbers should flow from assumptions, so that changing one updates the entire model. When looking for those inputs, the associate should know that an earlier note in Task 2 places assumptions in each tab as blue text inputs, not in a separate tab.